**Q: Am I right that Claude's Enterprise Search plugin only looks through documents and wikis? Our answers are usually buried in tickets or the CRM.**

No, its reach is wider than that. The Enterprise Search plugin in the Claude marketplace treats all of a company's tools as one searchable knowledge base. According to its listing, a single query searches chat, email, cloud storage, wikis, project management, CRM and ticketing simultaneously, so your tickets and CRM are among the kinds of tools it covers. The search runs across the sources you have connected, and the listing notes that results become more complete as you connect more MCP sources.